Developers who write in Rust and want typed requests and responses when working with Claude have a dedicated library for that purpose. It is the Rust SDK for the Claude API, where SDK stands for software development kit. Anthropic made it available as a public beta, giving Rust programmers a way to build with Claude in their own language.